Adding an end customer's ID by hand should change exactly one thing in the request body. On Amazon Bedrock `bedrock-runtime` with an earlier SDK version, you insert `user_profile_id` yourself, and every other field should stay untouched. The reason is URL construction: the SDK works out where to send the request by reading the body, specifically its `model` field and, for streaming requests, `stream: true`.